Each nightly deploy restarts the process behind a greenhouse-monitoring agent on the Claude API. The next morning the agent has forgotten that the sensor in bay four reads high and that the grower prefers to vent before watering. The developer has been pasting such notes back in by hand.

Memory addresses state that must persist across sessions, not just within one conversation. Claude reads and writes files in a memory directory, and what it stores there survives process restarts. The memory tool is client-side: Anthropic defines the tool, Claude works with a `/memories` directory, and the developer implements the storage backend that holds the files.

With that in place, the note about bay four can be written to a file in one session and read back in a later one. Context editing and compaction would not help here, because both operate within a session.